How long does a transcript last in Claude Managed Agents? It persists up to the point when the developer deletes it. The resource it belongs to, the session, is stateful. On the related matter of zero data retention (ZDR), the beta product is not eligible, and neither is its dynamic workflows feature, through which an agent writes programs that run many agents. One case is excepted from this: self-hosted Managed Agents under Legacy ZDR.